A tag-setting helper from a brewery's PHP stock system has the signature `function ($request, $next, $label = 'stock')`. Registered to wrap Claude requests, it finds an object in `$label` where it expected its default string.

The cause is how the Anthropic PHP SDK calls middleware, the code that runs around every HTTP request the client sends. Besides the request and `$next` (the closure that forwards it), the SDK passes the request's `Anthropic\RequestOptions` as a third argument. It fills that parameter on every call, so the default never applies. A callable whose third parameter serves another purpose must be rewritten before use as middleware. Moving the label into the closure's scope frees the slot:

```php
$label = 'stock';

$tagger = function ($request, $next) use ($label) {
    return $next($request->withHeader('x-label', $label));
};

$client = new Client(requestOptions: ['middleware' => [$tagger]]);
```

A middleware that needs the options declares `?RequestOptions $options = null` in third position.